To give one call a stricter time limit, the developer of a chess-commentary site considered changing a setting on the shared Claude client, making the request, and changing it back afterward. She worries about other requests running at the same moment.

The Anthropic C# SDK has `WithOptions` for temporary settings. It is available on any client or service, it keeps using the existing connection and thread pools, and it does not alter the client or service that it was called on. Nothing needs to be restored.

```csharp
using System;
using Anthropic;
using Anthropic.Models.Messages;

AnthropicClient client = new();

MessageCreateParams parameters = new()
{
    MaxTokens = 1024,
    Messages = [new UserMessageParam { Content = "Comment on the opening move e4." }],
    Model = Model.ClaudeOpus5_6,
};

var message = await client
    .WithOptions(options =>
        options with { Timeout = TimeSpan.FromSeconds(42) }
    )
    .Messages.Create(parameters);
```

Other code that uses `client` continues with the original configuration.